**Worked example: a stockroom question, seen from the user's screen**

Suppose a shop manager uses an agent built on the Claude API with thinking, meaning that Claude reasons about the task as well as answering it. The manager asks which products need restocking. Four techniques from Anthropic's thinking examples apply at different moments.

*The first seconds.* The application does not have to wait for the finished reply. It streams a thinking summary, so the manager reads a summary of Claude's thinking as it comes in, and the answer is shown afterwards.

*The middle of the job.* The agent looks up stock through its tools and reasons between those calls. If several tool-calling steps go by with nothing for the manager to read, the application notices, because it counts the silent steps. Its remedy is a turn-scoped system message requesting a progress update from Claude.

*The follow-up.* Next the manager asks about one of the flagged products. An agent of this kind can keep its reasoning from the previous turn as the conversation moves to the new one. Anthropic's example "Build an agent that thinks across tool calls" constructs a small inventory agent that does both things: it reasons between tool calls and retains that reasoning across turns.

*Afterwards, at the developer's desk.* The developer wants to know what the reasoning looked like and how large it was. With adaptive thinking, thinking blocks are where Claude's reasoning can be read. The same reasoning can be streamed, and the tokens that it takes can be counted. The cookbook guide "Work with thinking blocks" walks through those three tasks.